Creating items in a GoDaddy store from Claude covers collections, locations, products, variants and variant prices, going by the tool names in the GoDaddy plugin's marketplace listing. For products the names are `create_store_product` and `create_store_products`; for variants, `create_store_variant` and `create_store_variants`. The remaining three are `create_store_variant_price`, `create_store_collection` and `create_store_location`, which brings the group to seven tools.